**Q: Quick checklist, please: timer placement and which calls to include when measuring a Claude API message thread?**

A message thread lets calls after a conversation's first (continues) send only their new messages, so the cost it removes is the upload. The measurement has to include that cost.

- Start the clock before the request is sent.
- Measure over production's uplink. Skipping this step or the previous one makes the timing miss what the thread removes.
- Read time to first token (TTFT) over the calls after the first.
- Count failed continues and retries in that TTFT.
- Put request bytes per call beside the TTFT, because bytes vary far less than seconds do.